A hobbyist who built a knitting-pattern explainer on the Claude API has eight ideas for making it answer sooner and wants to rank them all. She checks quality by reading a few replies by eye, and she has no scored set of test questions.

The measured search is the Claude API latency method built for ranking many changes against each other, and it assumes three things. The project has an eval that covers this workload, the user wants many changes weighed, and a budget for measuring has been approved or is about to be. She has the wish to compare, but no eval covers her pattern questions, so the measured search does not fit yet. Without all three conditions, the route is to try one change instead. With a covering eval and an approved budget in place, she could run the measured search on all eight ideas.